Supplier folders keep landing in Ravi's Vendors directory at a catering company, and they sit untouched until he remembers to look. He wants a first pass waiting for him each morning.

A scheduled task in Claude Cowork does this. Ravi has already saved his review rules as a custom skill called `/vendor-risk`. He gives Claude access to the whole Vendors folder so that it sees each vendor he adds, then either opens Scheduled in the sidebar or asks:

```
Set up a scheduled task for weekdays at 9am: check Vendors for any new risk-review folder, run /vendor-risk against the docs inside, and write the scored memo and mitigation list to that folder.
```

Because the folder is on his computer, he has to keep the machine on and awake with the Claude desktop app open so that Claude can access it during the task.